**Our proxy won't CONNECT to raw IPs, and we can't drop NO_PROXY. How does the Claude apps gateway reach our IdP?**

Have the gateway connect to your identity provider (IdP) by hostname, which requires v2.1.331 or later. With `oidc.use_proxy: true` alone, the gateway resolves each IdP hostname itself and asks the forward proxy to `CONNECT` to the IP address, which your proxy refuses. Proxy-only egress also hands hostnames to the proxy, but it needs `NO_PROXY` and `no_proxy` empty, so your entries rule it out.

Connecting by hostname fits your combination. Add `CLAUDE_GATEWAY_IDP_CONNECT_BY_HOSTNAME=1` to the gateway's environment alongside `oidc.use_proxy: true`. The gateway then stops checking the address a proxied IdP hostname resolves to, so the proxy must refuse names resolving to loopback, unspecified (`0.0.0.0`), link-local, or cloud metadata addresses.